**Timeline: how TAMKO Building Products moved to AI and Claude**

These milestones at the Kansas-based shingle maker come from Chairman and CEO David Humphreys's interview in Anthropic's customer story on TAMKO.

- **2022.** TAMKO adopted a goal of largely self-running plant processes that adjust and correct toward their target. Humphreys said the data and discipline were in place, but an engine for understanding such complex data was not.
- **Early 2024.** Humphreys saw what large language models could do and judged them the missing piece.
- **January 2025.** TAMKO's manufacturing VP issued a mandate to use AI ten times a day and get used to it.
- **July 2025.** The first virtual AI Summit took place, with 16 TAMKO employees presenting real use cases and more than 200 dialed in. Each summit asks what the business problem was, how AI was applied and what the value was.
- **Late in the year before the interview.** A test group of ten people received Claude, and within weeks they had shifted nearly all of their daily work to it.
- **January of the interview year.** TAMKO rolled Claude out company-wide.
- **During the interview year.** On the polyester mat line in Columbus, Kansas, AI had earlier shown that the extrusion pressure TAMKO watched was an analog for polyester characteristics and other key factors. Claude now went further, finding that an existing pump could gauge polyester viscosity in real time and warn of a filament break about an hour ahead.
- **At the time of the interview.** Active Claude users had risen from 26 to 503, more than half the company. TAMKO had held five summits, and the latest was the first to feature agents doing real work.